**Canceled a batch, it's now in a `canceling` state and requests are still finishing. Bug?**

No, that is how cancellation works in the Claude API's Message Batches API. After you POST to `/v1/messages/batches/{message_batch_id}/cancel`, the Message Batch does not halt instantly. It enters `canceling`, an intermediate state in which the system may complete requests that are already in progress and cannot be interrupted. Only after that is the cancellation finalized.

So a few more completed requests during `canceling` are expected behavior. The batch's `request_counts` reports how many requests were actually canceled, and the individual results within the batch show which ones they were.